With 15,000 colleagues producing ideas, a company's AI work can splinter into unconnected projects. One cable provider's remedy is to let employees build while confining that building to a company-provided construct in which use cases can be gated. Eric Pace, who leads the Center of Excellence for AI at Cox Communications, called this arrangement a funnel when he explained Cox's practice to Anthropic in a Q&A published on June 25, 2026.